**Q: Our sandbox is locked down, so I was going to switch on computer use for all customers by default. Any reason to tell them first?**

Yes. Before you enable Claude's computer use tool in your own product, inform your end users of the relevant risks and obtain their consent. The order matters: disclosure and consent come first, and the feature gets enabled afterward. A locked-down sandbox is a separate precaution and doesn't replace that step. The risks worth explaining are specific to giving Claude screenshot, mouse and keyboard control. They differ from those of standard API features, they're heightened when the internet is involved, and they include prompt injection, where instructions on a webpage or in an image might override yours or cause mistakes.